"Available" for all models in the Messages API is one status shared by seven platforms when it comes to receiving Claude's tool input before the server buffers or validates it. Microsoft Foundry has it, and so does the Claude API. Both the Google managed and Anthropic managed versions of Claude Models on Google Cloud match them, along with Claude Platform on AWS, Amazon Bedrock and Amazon Bedrock (bedrock-runtime). Platform choice among these seven therefore does not change the listed support for fine-grained tool streaming.